**I assumed that for an agent to delegate to itself, I'd need a second, identical `anthropic_beta_agent` resource. Is there a shorter way?**

There is. Add a `{ self = {} }` entry to a `predefined_agents` list in the agent's `multiagent` argument, and the agent can delegate to copies of itself. In the Anthropic Terraform provider, these settings go inside the dated type object, `multiagent_20261001`:

```hcl
multiagent = {
  multiagent_20261001 = {
    subagents = {
      enabled = {
        predefined_agents = [{ self = {} }]
      }
    }
  }
}
```

The entry holds no `id` or `version`. Entries that name another agent use a different shape, `{ agent = { id = ..., version = ... } }`.